**Fable 5.1 is shown as disabled in my `/model` picker. Can I force it by configuring the model on my machine? We have Zero Data Retention on Enterprise.**

That won't get around it. Claude Fable 5.2, Fable 5.1 and Fable 5 require data retention by default. Where a Zero Data Retention (ZDR) organization can't use them, Claude Code's `/model` picker either leaves them out or shows them as disabled. The server also rejects requests for those models however the client is configured, so a local change has no effect. Access for a ZDR organization or workspace is governed by the Covered Models policies, not by Claude Code.